**Q: Agent Battle's `setup.sh` is safe to re-run after a fix, correct? And how does `/cwc-setup` tell whether it worked?**

Correct, the script is idempotent. The `/cwc-setup` Claude Code command in anthropics/cwc-workshops has Claude run it and capture the full output:

```bash
./setup.sh 2>&1
```

Output that ends in the boxed `OPEN THIS IN YOUR BROWSER` block means success. A `✗`, which is a line from the script's `die()`, means failure, and Claude is told to match that error against the playbook in CLAUDE.md and fix it. After each fix it runs `./setup.sh` again, looping until `▸ ready`. If an error isn't in the playbook, the instructions have Claude explain what it sees and ask whether you want it to dig in.